Whether a request leads to a Safety Case determines whether a readable copy of its prompt and response arrives in the customer's bucket. With a Safety Case, which the customer's team reviews, the copy is delivered and the team can read it; without one, the bucket doesn't get it. These copies are the Transcripts of Enterprise Frontier Safeguards (EFS), and the rule applies when a platform's customer holds their own bucket.